**I'm curious whether anyone selling to big enterprises has actually run Claude on Azure. What did Bolt say about it?**

Bolt gave a statement in the announcement of Claude's general availability in Microsoft Foundry. It said: "Running Claude models on Azure has given us the sustained throughput and reliability our enterprise customers expect." Bolt then tied this to its market, saying that "the combination of frontier model quality and enterprise-grade infrastructure is what makes Bolt viable for the Fortune 500." These are Bolt's own claims about its experience with Claude models on Azure.